**Glossary: six terms for an orchestration mode on the Claude API**

These definitions follow Anthropic's Python example, which runs `claude-opus-5-6`.

**Orchestration mode.** A session-level switch that the developer builds, since Claude Platform offers no request parameter for it. Its three parts are an effort value, system messages sent mid-conversation to announce the mode, and a tool description that grants standing consent for multiagent fan-out. The announcement needs a model and platform that support mid-conversation system messages.

**Effort level.** One of the documented Effort values; the example picks `xhigh`. No secret tier sits above the published list, so the mode gets its additional thoroughness by combining a documented value with reminders and tool-description consent.

**Standing consent.** Wording in the orchestration tool's description (the tool is named Workflow) that instructs the model to author and run a workflow for each substantive task without first asking. It holds only while the mode is on, and conversational or trivial turns are still handled solo.

**Refresher.** A one-line reminder, `MODE_REFRESH`, that the mode remains active. The full announcement, `MODE_ENTER`, is sent a single time at activation. The refresher follows only after several user turns, at this interval:

```python
TURNS_BETWEEN_REFRESHERS = 10
```

**Quality pattern.** A way of structuring a workflow that the Workflow description makes available to the model. There are three: a verification wave, a completeness critic, and multiphase sequencing.

**`report_findings`.** A tool handed to the subagents, the parallel agents that carry out subtasks. With it, their results come back as structured JSON instead of prose.